**Is there a way for Claude to find the tools it needs as it goes?**

*I've built several agents on the Claude API, and the current one has a long list of tools. I'd like Claude to pick up a tool at the point where it needs it. I saw "tool search" mentioned, but I took that to be another name for web search.*

They are separate tools. The tool search tool on Claude Platform lets Claude discover tools and load them on demand, which matches what you describe: a tool is found and loaded when it is needed.

The similar names hide different targets. With the web search tool, Claude searches the web and cites the results. With the tool search tool, the things Claude discovers are tools. For on-demand tool loading in your agent, choose tool search.